**Q: If I authorize a connector centrally in Claude, is it all-or-nothing, with everyone getting the same access?**

No. Enterprise-managed auth, which lets admins on Claude's Team and Enterprise plans authorize connectors for the organization, leaves several decisions to you. You decide which connectors are enabled, which groups or roles get them, and at what access level. Role-based permissions let you pick exactly which roles receive each connector, so different teams get access that fits their work. You also choose which permissions Claude can request when members connect, and you can narrow those permissions further for individual roles.